**Q: There's a company plugin in my Claude Desktop with no Uninstall option. Why, and would it stay gone if my copy were deleted?**

A hidden **Uninstall** is what you see when an administrator marks a plugin as required. In Claude Desktop on 3P, admins can deploy plugins through a system-wide folder called `org-plugins/`, and each plugin's manifest, `.claude-plugin/plugin.json`, can carry an `installationPreference` field. When that field is `"required"`, the plugin installs automatically and **Uninstall** is hidden.

Deleting your copy wouldn't last. If a user's copy of a required plugin is removed, it reinstalls at the next sync, and a sync happens when Claude Desktop launches or when a session starts. Since only administrators should be able to modify `org-plugins/`, ask yours about changing the setting.